On the sprint board of a car-wash membership chatbot sits a three-day ticket: "write code that swaps our identity provider's token for Claude access." The bot already calls the Claude API through the Anthropic SDK.

Most of that ticket is unnecessary. Workload Identity Federation (WIF) performs the swap: an OIDC JWT issued by the workload's identity provider goes to `POST /v1/oauth/token` under the RFC 7523 `jwt-bearer` grant, and a short-lived Anthropic access token comes back. The SDK builds that request itself from environment variables, so nobody using it has to assemble the body by hand.

What remains is configuration. The developer sets `ANTHROPIC_FEDERATION_RULE_ID` to the `fdrl_...` ID of the federation rule to evaluate, `ANTHROPIC_ORGANIZATION_ID` to the organization's UUID, and `ANTHROPIC_IDENTITY_TOKEN_FILE` or `ANTHROPIC_IDENTITY_TOKEN` for the JWT. A rule enabled for all workspaces or for more than one also requires `ANTHROPIC_WORKSPACE_ID`.